**Self-managed GitLab instances: network requirements**

A self-managed GitLab instance can host an organization plugin marketplace for Claude's Team and Enterprise plans when two network conditions hold. The instance must be reachable from the public internet over HTTPS, and the firewall must allow Anthropic's outbound IP addresses. The error "A secure connection couldn't be established" usually means that the CA certificate is missing or wrong.